**Identifying the rule and the workspace in a disable request**

To disable a workload identity federation rule for a workspace, the Claude API has to know which rule and which workspace are meant. The rule's ID goes in the string path parameter `federation_rule_id`, and the target workspace's ID goes in the string path parameter `workspace_id`. A request may add the `anthropic-version` header, though it is optional. These inputs belong to the Remove Federation Rule Workspace endpoint:

```
DELETE /v1/organizations/federation_rules/{federation_rule_id}/workspaces/{workspace_id}
```